Jonas builds a fitness app in React Native. Testing registration means inventing another email address, waiting for a code, and typing it into the phone screen, and he repeats this whenever he touches the onboarding flow.

The Claude marketplace plugin Proxy Mail QA includes `mobile-sign-up-testing`, a skill for this kind of work. It tests sign-up, email verification codes, magic links (emailed links that sign a user in) and password resets. Supported app types are iOS, Android, React Native, Expo and Flutter, so Jonas's project qualifies. The skill uses disposable Proxy Mail QA inboxes, which supply the addresses he had been making up by hand. One way it runs the tests is by driving the iOS Simulator.